# Rewrite notes: moving a Ruby service with refusal fallback to C#

A team is rebuilding a Ruby worker in C#. The worker makes non-streaming Claude calls through the SDK's beta refusal fallback middleware, which retries refused requests on a list of fallback entries. Three things change.

## The class name

Ruby's `Anthropic::BetaRefusalFallbackMiddleware` becomes `BetaRefusalFallbackHandler` in C#.

## How the state object reaches a call

Ruby hands the middleware's state to each request as an option:

```ruby
state = Anthropic::BetaFallbackState.new
# on the call: request_options: {fallback_state: state}
```

TypeScript and PHP also use a request option, named `fallbackState`, with a state built by `new BetaFallbackState()`; PHP can take it as the constructor's `state` too. C# uses a scoped block:

```csharp
var state = BetaFallbackState.Create();
using (state.Use())
{
    // beta Create a Message call
}
```

Python is the other SDK with a block, pairing `BetaFallbackState()` with `with state:`.

## What happens when a retry fails

Ruby and C# both continue to the next entry when a non-streaming retry returns an error. That sets them apart from Python, TypeScript, Java, Go and PHP, which raise the error. The two differ at the end of the list: Ruby gives back the refusal when the last entry fails, whereas C# raises the last entry's error. Ruby code that only inspected the response for a refusal needs exception handling after the port.

C# has one more step. When a retry gets a 400 error, carried a credit token (the token a refusal can include), and came from an entry with fields besides `model`, the handler first resends it once without the token. Go and PHP resend any token-carrying retry once after a 400, with no condition on the entry's fields.